**Two checks on your organization before reading Claude Academy data**

Whether the Admin API will return Claude Academy enrollments depends on the organization behind the key. First, is it a Claude Enterprise organization? If not, only a key from one will work. Second, is HIPAA readiness enabled? If so, the enrollments endpoint can't be used and nothing fixes that. On `GET /v1/organizations/academy/enrollments`, the HIPAA readiness case appears as a 404, while the wrong organization type appears as a 400 with the message `this endpoint is not supported for this organization type`.